Claude Code v2.1.222 marks a change in the first-run connectivity check, the test of `api.anthropic.com` and `platform.claude.com` that runs before sign-in. Earlier versions sent this check over a different proxy transport than API requests used, and it had no timeout. Behind a proxy whose URL had the `https://` scheme, the check could hang on `Checking connectivity...` indefinitely and then fail, even though API requests through that same proxy succeeded.